A project coordinator at a design agency asks what actually happens after someone types a command in Zoom chat to start the morning check-in. She needs the sequence for a handover note.

The partner-built Zoom plugin in anthropics/knowledge-work-plugins gives the flow in its rivet-sdk skill, under the Team Chat standup bot scenario, which uses the Rivet modules `ChatbotClient` and `TeamChatClient`. There are three steps:

1. The slash command enters the chatbot webhook, the address at which the bot receives events.
2. The bot queries channel and member lists through Team Chat endpoints.
3. The bot posts or updates interactive message cards.

The second step is where the bot learns about the channel and its members before it responds. In the third step, the bot may post a new card or update one that already exists.